**Welcome note to a new teammate: your first day with Claude in Java**

Hi Tomás,

Our services reach the Claude API through the Anthropic Java SDK. Here is what you need before your first commit.

The library lives under the group `com.anthropic`, its artifact is `anthropic-java`, and the version is `3.24.0`. A Gradle project declares it in one line:

```groovy
implementation("com.anthropic:anthropic-java:3.24.0")
```

You will meet two client classes with similar names. `AnthropicClient` is the type you give your variable. `AnthropicOkHttpClient` is the class that creates the client, through either `fromEnv()` or `builder()...build()`. They come from different packages:

```java
import com.anthropic.client.AnthropicClient;
import com.anthropic.client.okhttp.AnthropicOkHttpClient;

AnthropicClient client = AnthropicOkHttpClient.fromEnv();
```

On your laptop, use exactly that last line. `fromEnv()` resolves credentials from the environment and accepts any of three sources: a variable named `ANTHROPIC_API_KEY`, a variable named `ANTHROPIC_AUTH_TOKEN`, or the profile that `ant auth login` creates. If you have already logged in with that command, your code needs no key in it.

You may also come across this form:

```java
AnthropicClient client = AnthropicOkHttpClient.builder()
    .apiKey("your-api-key")
    .build();
```

Keep it for the situation where one specific key must be injected into the client. It is not the default for local development, and a key should never be hardcoded into the source file. If you find yourself pasting a key between those quotation marks to get a quick test running, set `ANTHROPIC_API_KEY` and go back to `fromEnv()`.

See you at standup,
Mireille